An engineer at a freight company submits a bundle of shipping manifests to Claude in a single Python call and prints what comes back. He expected extracted cargo lists, finds none, and suspects that his PDFs were malformed.

```python
message_batch = client.messages.batches.create(requests=requests)
print(message_batch)
```

In this code, `client` is `anthropic.Anthropic()` and `requests` is his list of entries, each holding a manifest PDF and a question.

The missing answers are expected. The call belongs to the Message Batches API, which handles many PDFs in one request, and message batches process asynchronously: the work continues after the create call returns. His program therefore needs two stages. The first calls `client.messages.batches.create` to submit the manifests. The second checks the batch's progress and retrieves the results once processing ends, and the code that stores cargo lists belongs there.